# Timeline: five Claude Platform releases on January 5 and 7, 2027

Two release dates in the first week of 2027 brought five changes. Each entry notes the scope, since several changes applied to "most" or "some" cases and not to all.

## January 5, 2027

**App Attest.** iOS and macOS apps that use App Attest gained the ability to call Claude Opus 5.6 and Claude Fable models. *Scope:* apps on those two operating systems that use App Attest.

**Compliance API.** Its user preferences endpoint started withholding some members' saved instructions. *Scope:* some members only, on an endpoint that was in beta.

## January 7, 2027

**API keys.** Sensitive actions were blocked for API keys in a Claude Console organization. Inviting members was given as an example of such an action. *Scope:* this was the default behavior.

**Admin API.** Managing admins became possible through the Admin API. *Scope:* most Claude Console organizations.

**Plugins.** A Git-synced update to a member-owned plugin became able to wait for its content scan. While it waited, the member kept the version already in hand. *Scope:* updates synced from Git to plugins owned by members.

## Reading the direction of each change

| Change | Direction |
| --- | --- |
| App Attest model access | Added |
| Admin management by API | Added |
| Plugin updates waiting for a scan | Added |
| Sensitive actions by API key | Restricted by default |
| Saved instructions in user preferences | Withheld for some members |